Daniel trains new staff at a design agency and needs to explain, step by step, what happens when someone asks Claude Cowork to hunt through company tools for brand documents.

In Tribe AI's Brand Voice plugin, the `/brand-voice:discover-brand` command tells Claude to follow the instructions of the discover-brand skill in six steps:

1. Check `.claude/brand-voice.local.md` for settings.
2. Validate platform coverage, stopping if no document platforms are connected and warning about gaps.
3. Briefly confirm scope with the user: which platforms, and whether to include transcripts.
4. Delegate to the discover-brand agent for an autonomous 4-phase search.
5. Present the structured discovery report.
6. Offer next steps.

Daniel can point out to trainees that the user is consulted at step three, before the autonomous search begins in step four.